**Claude Desktop 4.16336.0 and 6.6395.0 for the Claude Enterprise migration**

Claude Desktop 4.16336.0 is the minimum version that every computer should run before the configuration change that moves users from a cloud provider to Claude Enterprise. Each user's work migrates on whichever version is installed when they first open Claude Enterprise after that change. Version 6.6395.0 or later is needed where Anthropic has turned on the migration of memory for the organization. Older releases can move a migrated project to the user's Claude account before Claude copies its memory, in which case the project's memory isn't copied.